**How far a developer gets without writing worker code**

A solo developer makes a knitting-pattern converter and would rather run a ready-made command than maintain a service. Before committing, he asks what the command-line route covers and where it ends.

Claude Managed Agents (beta) offers the `ant` CLI worker, a self-hosted process that claims work from the queue. It covers three things:

- Always-on polling, in which a long-running process checks the queue continuously.
- Sandbox per session, in which each claimed session gets a fresh sandbox.
- Memory stores, with default sync settings.

Two capabilities are missing: it can't be triggered by webhooks, and it doesn't support custom tools. The converter needs neither today, so the CLI is enough. Should he later add a custom tool for his yarn database, want webhook triggering, or need configurable memory sync, he'd switch to an SDK worker in Python, TypeScript or Go.